**Forty turns, one summary, five kept turns**

A chat client replaces turns 1 to 35 with a summary and resends turns 36 to 40 exactly as they were. With a model that has preserved thinking, such as Claude Fable 5.1, the thinking in turns 36 to 40 fails the Claude API's check, since it was generated while all the earlier turns were in the request. This pattern is keep-tail compaction. Client code cannot express it in append-only form, where nothing already sent changes, without the `compact-2026-09-04` beta for on-demand compaction.